Anthropic's four questions for choosing a Claude model, published on July 24, 2026, concern difficulty, latency, access and unit economics. The first asks how hard the task is, since work that typically takes a lot of time, involves multiple steps or is previously unsolved suits a more capable class. The second asks about latency needs. The third asks about access constraints, because not all organizations make all model classes available to all roles. The fourth asks about unit economics: higher production volumes may be more appropriate for lower classes, particularly if evaluations show those tasks are completed satisfactorily.